**Q: I parse Claude Code's stream-json output and can't see what my subagents wrote or thought. How do I rebuild their transcripts?**

Add `--forward-subagent-text`. By default, Claude Code leaves the text and thinking blocks of a foreground subagent out of the stream. With the flag, those blocks arrive as `assistant` and `user` messages that have `parent_tool_use_id` set, which lets you reconstruct each subagent's transcript.

```bash
claude -p --output-format stream-json --verbose --forward-subagent-text "query"
```

The flag needs Claude Code v2.1.211 or later, and it requires both `--print` (`-p`) and `--output-format stream-json`. If changing the command line is awkward, the `CLAUDE_CODE_FORWARD_SUBAGENT_TEXT` environment variable enables the same behavior.